**Q: Beginner question. After sorting failures in my Claude app's stalled eval, which ones can I still fix by writing more content?**

A: Just the artifact gaps. The artifact is whatever you're tuning, and a gap means that the model never had the fact it needed. You recognize it in the transcript: the model is guessing or searching for something. That is exactly what the normal analyze -> apply -> run loop of `/claude-api hillclimb` handles, so keep going on those cases. The other four buckets each need something else. Grader disagreement needs a grader fix, harness/infra needs a harness fix, structural failures need reorganizing, and variance means reporting best-so-far, then raising reps or changing target.